**Building the callback route for our Claude Platform OAuth app. I assumed a failed authorization would arrive as a JSON body. Which fields do I parse?**

There's no JSON body to parse on that route. When an authorization fails, `auth.claude.com` sends the browser to your redirect URI with four query parameters: `error`, `error_description`, `state`, and `iss`. Read them from the URL.

The `error` values are standard OAuth 2.0 errors from RFC 6749, with one exception: `user_profile_already_linked` isn't in that standard, so make sure your code recognizes it.

You only receive these errors when the request's `redirect_uri` matches a URI registered on your app. For any other `redirect_uri`, the browser isn't redirected. Claude Platform OAuth is a Beta Service, so its endpoints, parameters, and behavior can change.